When `gh`, `gcloud` or `terraform` runs inside Claude Code's Bash sandbox on macOS and has to verify TLS behind a MITM (man-in-the-middle) proxy, the setting that makes this possible is `sandbox.enableWeakerNetworkIsolation`. It sits directly under `sandbox`, not under `sandbox.network`. Placement is unrestricted, so it may live in your user settings, the project's settings, local settings, or the managed settings that your organization deploys.